The pilot went well, and now a program coordinator must plan what follows: when to open access to everyone, when to train people, and where questions should go afterward.

Money Forward's sequence with Claude Code offers one example. According to Anthropic's case study, the Japanese financial software company rolled out Claude Code organization-wide in July. In August it hosted a training workshop with Anthropic. After those two steps, the case study says, Claude Code became essential infrastructure.

Money Forward had created a public channel for the earlier small-group trial, where members exchanged thoughts and shared how they used the tool. That original trial channel became the official Claude Code channel, and it also became the most active AI-related channel in the company. Discussion of the tool thus continued in the channel where the trial had started.